# How MCP tools are named and permitted in the Claude Agent SDK

The Model Context Protocol (MCP) is an open standard that connects AI agents to external tools and data sources. Registering an MCP server in the Claude Agent SDK is only half of the setup, because every MCP tool also needs explicit permission. Until that permission exists, Claude can see that a tool is available and has no way to call it.

Permission entries refer to tools by full name. The pattern is `mcp__<server-name>__<tool-name>`, with double underscores between the parts. The server part is the name you registered the server under, such as its key in `mcpServers`. A server keyed `github` that offers `list_issues` therefore produces `mcp__github__list_issues`. The same full names go in `allowedTools` and in MCP permission rules.

Two cases change the server part. Characters such as `.` and spaces become `_`, so the key `my.server` yields `mcp__my_server__list_issues`. A server supplied by a plugin uses the plugin-scoped form of its name, which begins with `plugin_`.

The `allowedTools` option, spelled `allowed_tools` in Python's `ClaudeAgentOptions`, auto-approves tools one at a time or a whole server at once:

```python
options = ClaudeAgentOptions(
    mcp_servers={
        # your servers
    },
    allowed_tools=[
        "mcp__github__*",
        "mcp__db__query",
        "mcp__slack__send_message",
    ],
)
```

The first entry ends in the wildcard `*` and covers every tool on the `github` server without listing each one. The second entry approves only `query` on the `db` server, and the third approves only `send_message` on the `slack` server.